A Spanish or Chinese page in Claude Academy almost always plays its video in English, as does nearly all of the site's other content. Reading is often the alternative, because a transcript, where a video has one, is usually available in translation. Learners who want spoken German, French, Japanese, or Korean will find dubs on most, though not all, videos in two courses: Claude 101 and AI Fluency: Framework and foundations.